A ski resort's concierge bot on Claude Opus 5.5 wraps today's lift status in reminder tags, puts it into the guest's newest message, and deletes it with a regular expression on the following request. Comparing two requests with the `prefix_diff.py` script yields:

```
messages[i] (user) content[j] (text) removed
```

The same line ending in `inserted` appears when text is added to an old turn after the fact. Either one signals the inject-then-strip bug. Preserved thinking on the Claude API checks that the conversation ahead of a replayed thinking block has not changed, and this edit is reported as `reminder_stripped`, `history_block_stripped` or `block_inserted`, with kind `blocks_removed` or `blocks_inserted`.

Regex strips of reminder tags and inject-then-strip helpers are the code to hunt for. Once a lift-status note has been sent, it must remain in the history.